Whatever characters a webpage puts in its address will reach Claude unchanged if your application copies that address straight into a tab report. The Claude API does not alter tab URLs when it renders them into text, which makes them a channel for prompt injection. Clean page-supplied URLs on your side first, and only then write them to the `url` field of the `tabs` entries in the `browser_state` block that the browser use tool (`browser_toolset_20260801`) uses.